**When is it safe to lift the maintenance exclusion?**

Three conditions must hold before you remove a maintenance exclusion from a GKE cluster whose self-hosted Claude Managed Agents sandboxes moved to `v1beta1`: a newly created session can run a command, a session from earlier can too, and `v1alpha1` is absent from both version checks. A failing session is diagnosed with `kubectl -n cma logs deployment/cma-dispatcher`. Anyone midway through upgrading Managed Agents itself first completes the start of the new release, including its `helm upgrade` for sandbox charts left unswitched and not reinstalled. Together these tests are the migration check.